The Claude changelog entry "Ask Claude for a Home Screen widget," first published on December 14, 2026, received an update on December 21. The update announced that on iPhone and iPad, users could add a Claude-made widget to the Lock Screen. They could also run the widget's main action, like logging a glass of water, from Control Center, a Lock Screen button, or the Action button.